Unwrap, the Claude marketplace plugin for searching and analyzing customer feedback, includes tools for working with feedback entries and feedback data. Three of them refer to entries in their names: `sample_feedback_entries`, `analyze_entry_text` and `classify_feedback_entries`. A fourth, `query_feedback_data`, refers to data. All four are among the 24 tools on the Unwrap listing.